A junior attorney has just started using the Product Counsel plugin (`product-legal`) from Anthropic's `claude-for-legal` repository. He wants Claude to look hard at one worrying feature, and he is unsure what to type to get more than a quick answer.

The plugin's `feature-risk-assessment` skill, which writes a deeper assessment of a single feature or product area, is meant to be used when a user says any of these:

- "deep dive on this risk"
- "risk assessment for [feature]"
- "what could go wrong with"

For a new recommendations feed, he could write "risk assessment for the recommendations feed." The skill's description names one more route that doesn't depend on his wording: it is also to be used when `launch-review`, the plugin's broad review of a launch, flags a novel issue.